`entry.filename()` returns the name of a file in a Managed Agents session's beta file list, and that name was picked by the agent or by the uploader. Anthropic Java SDK code should therefore keep it for display, for instance printing it beside the file ID. The path on disk is built from the ID: `outDir.resolve(entry.id())`, where `outDir` is a per-session folder made with `Files.createDirectories(Path.of("session_files", session.id()))`.

```java
var outDir = Files.createDirectories(Path.of("session_files", session.id()));

// inside the loop over the session's file list
var target = outDir.resolve(entry.id());
System.out.println(entry.id() + " " + entry.filename());
```